**Did the IRC have to gather new data for its Claude dashboards to be useful? I figured that was where the value came from.**

It did not. The International Rescue Committee (IRC) built its offline dashboards with Claude Enterprise without changing how Ministry of Health facilities collect data. Kristy Crabtree, the IRC's global lead of technology for programs, located the value in information the organization already held. In Anthropic's customer story she said: "One of the most exciting parts of this is that it's going to let us turn data we already had but couldn't visualize into something we can actually use to make the decisions that we want to make."